**Q: Full aesthetics prompt or a narrower one for Claude frontends? Which is the default?**

Start with the full aesthetics prompt. The Claude Cookbook guide "Prompting for frontend aesthetics" (October 21, 2025), whose Python notebook calls `claude-sonnet-5-5`, treats it as a baseline that works well for general use. It is one block, wrapped in `<frontend_aesthetics>` tags, that covers typography, color and theme, motion and backgrounds, and lists generic choices to avoid. You can append it to a system prompt or a CLAUDE.md file.

Switch to an isolated prompt when you want more targeted control. An isolated prompt addresses a single dimension (typography, color or motion) or locks in one theme. For a new landing page with no fixed look, use the full prompt. If only the fonts need work, or several generations must share one style, use an isolated prompt.